**Sharing plugins with a user group**

On Claude Enterprise, members can share their own skills and plugins with a whole user group once two switches under Policy in Organization settings are on. The first is Skill sharing, which permits sharing with specific people. The second is Share with groups on the Policy tab of Plugins & skills, or Members can share plugins with groups when Policy is a separate page. The group switch alone is not enough. A member with custom roles must also hold both sharing capabilities, Share skills and plugins with org members and Share skills and plugins with groups.